Before adopting message threads (beta) on the Claude Messages API, a team checks the installed Anthropic SDK release. TypeScript `@anthropic-ai/sdk` and PHP need 1.2.0 or later. Python `anthropic` and Ruby need 2.2.0, and Go `github.com/anthropics/anthropic-sdk-go/v2` needs v2.2.0. Java needs 3.2.0, and C# `Anthropic` needs 13.2.0. Older releases of these seven SDKs lack three things: the `thread` request parameter, the tool runner's `thread` option and the thread helper that manages a thread's turns. In the Rust SDK, the `thread` parameter is available without a helper.